The morning after a host's processes were forcibly killed, an engineer on a warehouse-inventory agent finds the agent's notes still sitting in `/mnt/memory/`. On ordinary days that folder is cleared when a session ends.

This matches how Claude Managed Agents (beta) self-hosted sandboxes treat memory stores. A memory store is hosted by Anthropic, and the SDK's `EnvironmentWorker` (Python, TypeScript or Go) downloads a working copy to `/mnt/memory/<store-name>/` for the session. On teardown, the worker deletes that copy. A worker that is killed leaves it behind.

The working copy sits on the operator's infrastructure and is the operator's responsibility, so the engineer should plan for leftovers: after a worker is killed, check `/mnt/memory/` and clear what remains. This matters most where sessions share a filesystem, because isolation between them is also up to the operator.